An answer of 100k tokens is beyond what Claude Haiku 4.5 can return, since that model caps output at 64k tokens and context at 200k. A developer who needs longer outputs or much larger inputs from a Haiku model can move to Claude Haiku 5.5, which allows up to 128k output tokens and a 1M token context window. Cost estimates should account for long context pricing, the higher rates that apply when a Claude Haiku 5.5 prompt is long.